Every time a kindergarten teacher opens a new AI chat, she retypes the same background: what she teaches, what she cares about, what she hopes to accomplish. She wants to write it down once.

Claude Academy's AI Fluency for K-12 Educators course has educators build a context document for this purpose. It is a short, reusable document that gives AI context about the educator, starting with their values. She creates it with an AI's help, keeping student-identifying details out of the conversation, and saves it where she will find it again. The document is not finished after one sitting. She reuses it throughout the course and expands it as she learns how she wants to use AI in her practice.